**Claude Code is an hour into a job in my terminal. How do I push this session to the cloud so I can follow it on my phone?**

From the terminal, you can't push an existing session to the cloud. What you want is Remote Control, which leaves the session running on your machine and lets you continue it from your phone or a browser. In that session, run:

```
/remote-control
```

Remote Control is the better pick over a cloud session in two cases: the work is already under way in a terminal session, or the task needs something that exists only on your machine. Keep the computer on and the `claude` process running while you're away.